**Q: Chat tab on a 3P Claude Desktop deployment: does it exist, and what switches it on or off?**

It arrived in Claude Desktop v1.13576.0 on 2026-06-16. That release added the Chat tab to third-party (3P) deployments as a beta feature, and the managed configuration key that controls it is `chatTabEnabled`.

Two related points help when you set it up. First, letting Claude run code to analyze attachments was governed by a separate key that was off by default; it was introduced as `chatCodeExecutionEnabled` and renamed `chatAdvancedFileAnalysisEnabled` in v1.14271.0 (2026-06-18). Second, v1.13576.0 also added `betaFeaturesEnabled`, which disabled the Chat tab along with every other beta feature when set to false. That broader key was deprecated in v1.14271.0 in favor of the per-feature keys, including `chatTabEnabled`.